**Where users add a skill in Claude Desktop on 3P**

A user of Claude Desktop on third-party (3P) has three ways to get a skill of their own, provided the administrator allows it: write a new one, upload an existing one, or have Claude save one on request. Starting with version 19.39161.1, a search for skill-specific menu items comes up empty. Skills go through the **Plugins** page instead, where the **Add** menu offers **Create a plugin** and **Upload plugin**.